**Was Chatbase always a full multi-channel support tool? I have a vague memory that it started as a "chat with your documents" product.**

Your memory is right. Chatbase began as a document chat interface. According to Anthropic's case study on the company, the product changed because enterprise customers pushed for more sophisticated features. It grew into a platform that helps companies automate customer support across multiple channels while keeping their brand voice, using Claude. The case study also describes the later platform integrating with business systems so that its AI agents can take actions, from checking order status in Stripe to processing refunds with human oversight.